Setting up a cart or a remembered fact for a commerce agent eval does not take extra conversation. The precondition is injected instead: a runner puts `seen_products`, `cart`, `memory`, and `staged_changes` into the session state and memory store ahead of the turn. Multiple messages are written only when carrying state across turns is itself the behavior being tested, so most cases have a single entry:

```json
"turns": ["<the customer's or operator's message>"]
```

This rule for `state` and `turns` belongs to the commerce-evals skill in anthropics/commerce-agents.